**Thirty-one days, daily buckets, no extra dimension**

Up to 31 days, a bucket width of `1d` or none, and no other dimension in `group_by[]`: that is the only shape allowed for a per-project report spanning child organizations. The general limits for project grouping in Claude Platform's beta Usage and Cost Analytics API (`analytics-usage-cost-2026-08-24`) also allow `1h` for 3 days, `1m` for 6 hours, and an added dimension like `model` for 3 days. Those options disappear when a parent organization's key groups by `claude_project_id`, and requesting them produces a `400` error. The dimensions `cost_type` and `token_type` are exempt from the "other dimension" count.